Two counts head the progress view of an Agent SDK todo tracker: finished tasks over all tracked tasks, and tasks being worked on now. They come from the status values `completed` and `in_progress`. Below the counts, each task gets one line of text, normally its `subject`. A task that is in progress and has an `activeForm` label shows the label in place of the subject. In the Python Agent SDK version, this choice is made inside the tracker's own `display_progress` method:

```python
text = (
    task["activeForm"]
    if task["status"] == "in_progress" and task.get("activeForm")
    else task["subject"]
)
```